A bakery chain's ordering assistant answered a question ten minutes ago, and the developer who maintains it wants to see, without writing a script, whether that one call was credited to the chain.

On the Claude API, the **Logs** page in the Claude Console (https://platform.claude.com/messages/logs) allows this spot check. Open the request. If it carried a user profile ID, the `uprof_` value that attributes traffic to one end customer, the ID appears as **User profile**.

Coverage is limited. The page lists Messages API requests from the last 30 days. Batch, Claude Code, Claude Agent SDK and Claude Managed Agents requests aren't listed, so the chain's overnight batch job can't be inspected this way. For a broader answer, the Anthropic account team can be asked what share of end-customer requests carry a user profile ID.